Serverless services, virtual machines and Kubernetes pods on Google Cloud can all reach the Claude API with a Google-signed identity token through Workload Identity Federation (WIF). The covered surfaces are App Engine, Cloud Functions, Cloud Run, Compute Engine (GCE) and, with Workload Identity enabled, Google Kubernetes Engine (GKE). They share one property. Each can ask for a token representing the workload's attached service account, and the component that issues it is the instance metadata server.